**What's the minimum I have to change so my managed agent can draft a release note while a slow deploy call is still running?**

You need async tools, a beta feature of Claude Managed Agents, and three things have to be in place. First, send the required beta header `managed-agents-2026-04-01`. Second, set this field when you create the session:

```json
"async_tools": {"type": "enabled"}
```

Third, use a model that your platform lists for the feature. Claude Sonnet 5.6, for example, is listed on the Claude API, Claude Platform on AWS, and Claude Models on Google Cloud (Anthropic managed).

The setting applies to that one session. Your client must also answer each tool call that waits on it when the event arrives, so an existing client might need an update. Take extra care when a tool performs a risky step, as a deploy does.